The buffered `agent.message` event is always the authoritative record of what an agent said in Claude Managed Agents, including when live previews are turned on. Live previews are the incremental pieces of text sent while the model is still generating, ahead of that buffered event. They are an addition to the stream. A client that ignores them still gets a stream that is complete and correct.